# Five assumptions that break a transparency log verifier

Organizations with Access Transparency enabled get a transparency log: an append-only, signed record of `anthropic_access` and `cmek_preserve` events, read through the Compliance API. The log is in beta, so its endpoints and response shapes can change. Developers who write their own verifier should check their design against these assumptions.

**"I can download last month's checkpoint later."** A checkpoint is the signed statement that commits to every entry so far. The API never serves historical ones, and a consistency proof always extends to the newest published checkpoint. Save each checkpoint when you receive it.

**"An event with an index is verified."** The `transparency_log_leaf_index` on an Activity Feed event only says where to look. Verify an inclusion proof before you count the event as committed. Escalate when an index is present and its proof still cannot be fetched long after a covering checkpoint should have been published.

**"The index belongs in the bytes I rebuild."** It does not. The number is assigned when the event is appended, and it is not among the fields that form the leaf, which is the event's entry in the log.

**"Every activity has the key, sometimes as `null`."** On `GET /v1/compliance/activities`, only the two Access Transparency event types carry the integer, and only when they have a leaf. Without a leaf, the key is left out. A robust verifier still handles a missing key and a `null` value identically.

**"A `404` on a partial tile means lost data."** A partial tile is one that has not filled yet. After it fills, the partial address can return `404` while the full tile is available. Under C2SP tlog-tiles, the specification the log follows, the client must fall back to the full tile, and standard clients already do.